After her company adopted three new cloud apps in one quarter, a detection engineer found her alert rules out of date again. Her manager asks why the team cannot simply keep up.

Anthropic's case study on the security startup Artemis lays out the arithmetic. A skilled detection engineer might write a few rules per week. Each rule needs intimate knowledge of the log source and of the attack technique, plus careful tuning to minimize false positives (alerts on harmless activity). Whenever new SaaS tools are adopted or configurations change, the existing rules fall behind. Attackers have meanwhile sped up: the case study says AI-powered threats can now run from initial access to data exfiltration with minimal human intervention. Traditional security stacks, built on static rule sets and manual investigation, were not designed for that pace.